`default_inference_geo` is a workspace setting in the Claude Console that belongs to Claude Platform data residency. It sets where model inference runs for the workspace, so a Messages API developer using a supported model can choose a geography without editing individual calls. The alternative is to send `inference_geo`, with `"us"` or `"global"`, on each `POST /v1/messages` request. One exception applies: on Claude Models on Google Cloud (Anthropic managed), the workspace's inference geo settings are not configurable.